A grade-level lead spreads out twenty-five quiz papers and has to decide whether to pull one reteaching group or respond to students separately.

Anthropic's `k12-check-for-understanding` skill has Claude include help for this decision in the teacher notes for each item. Under what to look for across responses, the notes give two or three sentences on how to read the class pattern. A shared pattern may point to one prior-grade gap to which several students can all be routed. Alternatively, the responses may show scattered on-grade confusions, difficulties with the current standard's own demand, each needing different handling.

The skill attaches a test of the item's quality, referring to the rows that describe each response and its next step: "If two rows route alike, the data isn't working."